Sometimes you need to know why an investigation request from Anthropic was closed, but the JSON in your Case bucket has `status.type` set to `closed` and `status.reason` set to `null`. The file can't settle the question in that state. Enterprise Frontier Safeguards, which is in beta, offers another route on Claude Platform: look up the Safety Case with the Safety Cases API, where a reason is always supplied.